`g()` is the git wrapper in Anthropic's example rescue-branch `post-session` hook, a script that a Claude Code self-hosted runner executes when a session ends (self-hosted environments are in public beta on Team and Enterprise plans).

```bash
g() { git -c core.fsmonitor=false -c core.hooksPath=/dev/null \
        -c commit.gpgsign=false "$@"; }
```

Its `-c` options beat repo-local settings, so fsmonitor, hook-path and gpg-program configuration written by the session can't execute code with the hook's privileges. Under `--configure-git`, the last option also leaves the rescue commits unsigned. The wrapper doesn't cover everything: repo-local `credential.helper` and `pushurl` still apply, and so does `core.sshCommand` on a runner before v2.1.280.